Lowering the effort rescues a no-thinking request on one model and does nothing on three others. On Claude Opus 5, a 400 at `xhigh` or `max` is avoided by setting effort to `high` or below. On Claude Sonnet 5.6, Claude Opus 5.6 and Claude Opus 5.5, no effort level helps, because their thinking cannot be switched off and the Claude API returns a 400 each time. The Ruby SDK setting behind both outcomes is `thinking: { type: "disabled" }`.